**Tool loops and the right moment to alter thinking (Claude API)**

A tool loop is the run of requests in which Claude calls tools and the application returns results. It is the wrong time to alter the thinking setting. If the setting changes partway through the loop, the Claude API can drop thinking for that request, and it raises no error when it does. Make the change between turns, not while a turn is still in progress.